# Decision guide: which usage, cost or spend listing to call in the Anthropic TypeScript SDK

Six beta analytics methods in the Anthropic TypeScript SDK report usage or cost, and a seventh beta method lists effective spend limits. All seven are `list({ ...params })` methods that send GET requests. Choose first between usage and cost, then choose the shape named in the return type: items, time buckets or users.

| You want | Method under `client.beta.organization` | GET path | Returns |
|---|---|---|---|
| Usage items | `analytics.usage.list` | `/v1/organizations/analytics/usage` | `BetaAnalyticsUsageItemsReportPageCursor` |
| Cost items | `analytics.cost.list` | `/v1/organizations/analytics/cost` | `BetaAnalyticsCostItemsReportPageCursor` |
| Usage in time buckets | `analytics.usageReport.list` | `/v1/organizations/analytics/usage_report` | `BetaAnalyticsUsageReportTimeBucketsReportPageCursor` |
| Cost in time buckets | `analytics.costReport.list` | `/v1/organizations/analytics/cost_report` | `BetaAnalyticsCostReportTimeBucketsReportPageCursor` |
| User-level usage | `analytics.userUsageReport.list` | `/v1/organizations/analytics/user_usage_report` | `BetaAnalyticsUsageUsersItemsReportPageCursor` |
| User-level cost | `analytics.userCostReport.list` | `/v1/organizations/analytics/user_cost_report` | `BetaAnalyticsCostUsersItemsReportPageCursor` |
| Effective spend limits | `spendLimits.effective.list` | `/v1/organizations/spend_limits/effective` | `BetaSpendSummariesPageCursor` |

The names are easy to mix up, so check these three points before choosing:

- `usage` and `usageReport` are different sub-resources, and so are `cost` and `costReport`. Only `usageReport` and `costReport` return a time-bucket type.
- A `user` prefix, as in `userUsageReport` and `userCostReport`, marks the user-level reports. Their return types contain `UsersItems` rather than `TimeBuckets`.
- A question about which spend limits are in effect belongs to `spendLimits.effective`, which sits outside the `analytics` resource and outside the `/v1/organizations/analytics/` path.

A chart of cost by time bucket therefore calls `client.beta.organization.analytics.costReport.list({ ...params })`, while a table of cost by user calls `client.beta.organization.analytics.userCostReport.list({ ...params })`.